Tomás, a systems administrator at a publishing firm, hears that Anthropic has released a tool for managing its coding assistant across a company's cloud setup. Before reading further, he wants to know whether it has actually shipped and whether it is meant for someone in his role.

Anthropic's changelog on claude.com answers both points in its entry for the Claude apps gateway, titled "Manage Claude Code deployments on your cloud provider with the Claude apps gateway." The entry announced that the gateway "is now available" as a self-hosted control plane for running Claude Code on Amazon Bedrock, Google Cloud, or Microsoft Foundry. Its Department label reads "IT and admins," which is Tomás's line of work, and its Account type label reads "API." He can check that second label against the kind of account his firm holds.